Classifying a large dataset, running extensive model evaluations and analyzing a dataset are all large-scale jobs that can raise infrastructure concerns. Anthropic says developers can take on such tasks with Claude without those concerns by submitting them as batches. It calls this benefit "scalability for big data" and attributes it to the Message Batches API, introduced on October 8, 2024.